An error result followed by a thrown exception is what a `for await` loop sees in the TypeScript Agent SDK when a claim on a pre-started Claude Code process is refused. Reading the error result does not end the matter, because the throw comes after it, so the loop needs a surrounding `try`/`catch`. The query that behaves this way is the one returned by `claim()` on a spare from `prewarm()`, which is alpha and requires SDK v0.3.282 or later.

```typescript
// claimedQuery is the value returned by spare.claim()
try {
  for await (const message of claimedQuery) console.log(message);
} catch (error) {
  console.error(`Session ended with an error: ${error}`);
}
```